Before tightening permissions in Claude Code, a DevOps administrator named Lena wants to predict which of her team's forty plugins will start prompting for approval and which will keep running their pre-approved tools.

The answer depends on where each plugin came from. The `allowed-tools` field is where a plugin's skills and commands pre-approve tools. In Claude Code v2.1.284 or later, `allowManagedPermissionRulesOnly` applies to that field for plugins from every source except four kinds:

- Marketplaces (plugin catalogs) in her managed settings
- Her organization's claude.ai marketplaces
- Anthropic sources, such as built-in plugins
- Session-only plugins, such as one loaded with `--plugin-dir`

Each kind has conditions. For example, a marketplace matched only by a `hostPattern` or `pathPattern` allowlist entry doesn't qualify as managed, and a claude.ai marketplace of a member's own uploads doesn't count. Plugins outside the four kinds can prompt for their pre-approved tools.